The upgrade ticket for a garden-center inventory assistant has one line: change the model to `claude-fable-5-2`. A teammate recalls that the company's account was set up long ago under a zero data retention arrangement and asks whether that affects the plan.

It can block the upgrade. Claude Fable 5.2 and Claude Mythos 5.2 both require 30-day data retention, and Anthropic classifies both as Covered Models. Neither is available under legacy zero data retention (Legacy ZDR) unless Anthropic has expressly authorized it.

Before scheduling the change, the team should confirm whether the organization is under Legacy ZDR. If it is, using Claude Fable 5.2 under that arrangement requires Anthropic's express authorization. Choosing Claude Mythos 5.2 instead offers no way around the rule, since it carries the same retention requirement.